**Q: I signed in to a Claude apps gateway a while ago to try it out and don't need it anymore. I deleted the gateway settings and key, but Claude Code still won't give me Code Mode. What did I miss?**

Two more steps apply when you signed in to a Claude apps gateway and see `it isn't offered yet through a gateway or proxy`. Remove the gateway's entries from your user settings, and run `/logout`. Then connect directly and start a new session.

Be aware that `/logout` also removes your saved MCP server logins and plugin secrets.

This cleanup is for people who can drop the gateway. If an administrator set it up, you need it, or you use Claude for Government, turn off Code Mode (Claude Code's experimental feature for making tool calls from JavaScript) to stop seeing the line.